**Accuracy on our Claude eval has plateaued, and some of the "failures" look correct to me. How do I test the answer key?**

Sample ten cases and re-derive the expected answers independently, then compare your answers with the stored ground-truth labels. Mismatches point to labels that may be wrong.

Wrong labels put a cap on the accuracy you can measure, and that cap has nothing to do with the model: a correct response scored against an incorrect label counts as a miss. A well-known origin doesn't exempt a dataset from the check, because widely used benchmarks routinely carry meaningful label error. Do the ten-case sample before reading the plateau as a limit of the model or prompt.